After changing a travel-planning chatbot so that it reuses earlier turns, a developer tries to confirm the change by timing replies with a stopwatch. The usage data in each Claude Messages API response gives a direct check on prompt caching. The setup here is the multi-turn pattern: `"cache_control": {"type": "ephemeral"}` on the system message and on the final block of the final message each turn. In the Python SDK, the numbers for a `client.messages.create` response print with:

```python
print(response.usage.model_dump_json())
```

When the setup is right, three fields follow a pattern on each request:

- `input_tokens` is minimal, counting the new user message.
- `cache_creation_input_tokens` counts the new assistant and user turns, which are being written to the cache.
- `cache_read_input_tokens` counts the conversation up to the previous turn, which is served from the cache.